Style Advisor, J.Crew's AI stylist built with Claude, launched on November 12, 2026 with further development planned. As of that date, J.Crew planned over time to make it more personal by tailoring suggestions to each customer's preferences and past purchases. The company also planned to bring Style Advisor to more markets and product lines.